Yuki writes internal tooling docs and is packaging them so Claude can help colleagues with the company's deployment system. Her single instruction file now mixes reference tables, worked examples and known problems. A teammate told her that only one extra file with a fixed name would be read.

A custom Claude skill allows any number of markdown files in its top-level folder. According to the Claude Cookbook notebook "Building Custom Skills for Claude", published October 15, 2025, every `.md` file in the root directory is available to Claude when the skill is loaded, not just `SKILL.md` and `REFERENCE.md`. Yuki can split her material like this:

```
skill_name/
├── SKILL.md            # Main instructions (required)
├── REFERENCE.md        # API reference
├── EXAMPLES.md         # Usage examples
├── TROUBLESHOOTING.md  # Common issues
└── CHANGELOG.md        # Version history
```

Only `SKILL.md` is required, and the other names are examples, since any `.md` file she includes counts.